**Q: Three quick ones on the Zoom Video SDK for Linux: what's in the file transfer progress struct, what's in the phone invite struct, and why can't I find `ZoomVideoSDKStreamingJoinContext`?**

A: `FileTransferProgress` reports `transferredSize` and `totalSize`, along with a float `percentage`. `InvitePhoneUserInfo` holds `countryCode`, `phoneNumber` and `displayName`. The streaming join context struct is spelled `ZoomVideoSDKSteamingJoinContext` in the Linux API reference of the Zoom plugin's video-sdk skill, with "Steaming" where you typed "Streaming".

```cpp
struct FileTransferProgress {
    unsigned long long transferredSize;
    unsigned long long totalSize;
    float percentage;
};

struct InvitePhoneUserInfo {
    const zchar_t* countryCode;
    const zchar_t* phoneNumber;
    const zchar_t* displayName;
};
```